# The beta counterparts of Models, Messages and Batches in the Anthropic TypeScript SDK

The Anthropic TypeScript SDK groups its beta methods under the `client.beta` namespace, where `client` is the SDK client object. Three resources there repeat ones found outside the beta namespace: Models, Messages and Message Batches. The HTTP paths match their non-beta versions, and the return types carry a `Beta` prefix.

**Models.** `client.beta.models.retrieve(modelID, { ...params })` sends GET /v1/models/{model_id} and gives back a `BetaModelInfo`. For the whole catalog, `client.beta.models.list({ ...params })` sends GET /v1/models and gives back a `BetaModelInfosPage`.

**Messages.** A call to `client.beta.messages.create({ ...params })` posts to /v1/messages and produces a `BetaMessage`, where `client.messages.create` on the same path produces a `Message`. Token counting follows suit: `client.beta.messages.countTokens({ ...params })` posts to /v1/messages/count_tokens and produces a `BetaMessageTokensCount`.

**Batches.** Six methods live under `client.beta.messages.batches`. Three of them return a `BetaMessageBatch`:

- `create({ ...params })`: POST /v1/messages/batches
- `retrieve(messageBatchID, { ...params })`: GET /v1/messages/batches/{message_batch_id}
- `cancel(messageBatchID, { ...params })`: POST /v1/messages/batches/{message_batch_id}/cancel

The other three each have a type of their own. `list({ ...params })` issues GET /v1/messages/batches and returns `BetaMessageBatchesPage`. `delete(messageBatchID, { ...params })` issues DELETE /v1/messages/batches/{message_batch_id} and returns `BetaDeletedMessageBatch`. `results(messageBatchID, { ...params })` issues GET /v1/messages/batches/{message_batch_id}/results and returns `BetaMessageBatchIndividualResponse`.

Because the paths are shared, moving a call from `client.messages` to `client.beta.messages` means updating type annotations: a variable typed `MessageBatch` becomes `BetaMessageBatch`, and `MessageTokensCount` becomes `BetaMessageTokensCount`.